Two cutoffs decide how a residue is classed when a binder's structure is profiled: 0.20 and 1 Å². The first is relative accessibility, measured on the binder alone, and a residue at or above 0.20 counts as exposed. The second is the accessible surface lost once the partner chain is present, and a loss of at least 1 Å² makes it an interface residue. These are the definitions used for the developability descriptors in the back-tests of Binder Gauntlet, a skill for designing de novo miniprotein binders.